**Handling the preserved-thinking 400 in code**

The preserved-thinking 400 is the Claude API error for a replayed `thinking` block whose preceding conversation was edited. Do not resend the refused body. Retry once with the beta header and the drop setting (other `thinking` fields omitted):

```
anthropic-beta: thinking-binding-controls-2026-08-01
```

```json
{"thinking": {"block_binding": {"prefix_mismatch_behavior": "drop_block"}}}
```

Save that choice with the session, so that all later requests send it as well, including those made after a restart.